"Opus or Sonnet, your call," says the owner of a pottery studio's online shop, leaving the freelancer to find out which versions can power a glaze-recommendation agent. In the Claude Console's builder for Claude Managed Agents, seven Opus models are usable: `claude-opus-5-6`, `claude-opus-5-5`, `claude-opus-5`, `claude-opus-4-8`, `claude-opus-4-7`, `claude-opus-4-6` and `claude-opus-4-5-20251101`. Four Sonnet models are usable as well: `claude-sonnet-5-6`, `claude-sonnet-5-5`, `claude-sonnet-5` and `claude-sonnet-4-6`. The freelancer picks one in the model and system prompt field, then starts a test session in Console's inline session runner to see whether the prompt and tools produce the expected behavior. Whichever model he settles on, the builder is in beta, and Managed Agents is in beta on the Claude API and Claude Platform on AWS with the required header `managed-agents-2026-04-01`.